**Would a 30-day expiry rule on the files bucket be a sensible way to cut storage costs?**

*Self-hosted Claude Managed Agents on Kubernetes, about to create the bucket for the Files API.*

Leave that rule off. The bucket that acts as the file store, holding the contents of every file, should have no rules that delete objects. Rules that archive or lock objects are ruled out too. To remove files that are no longer needed, clients can delete them through the Files API, which is in preview on self-hosted servers.

Two more requirements apply when you create the bucket: make it private, and dedicate it to this purpose so that it holds nothing else.